A coffee roastery's ordering tool should forecast bean demand, chart the trend, and line up sales timestamps from cafés in different time zones. The developer is listing dependencies and asks which ones she has to supply for Claude's scripts.

For this job, none. The container behind the Claude API's code execution tool comes with these Python libraries pre-installed:

- **Data science:** pandas, numpy, scipy, scikit-learn, statsmodels
- **Visualization:** matplotlib, seaborn
- **Math:** sympy, mpmath
- **Utilities:** tqdm, python-dateutil, pytz, sqlite3

Claude can load the sales history with pandas, fit a forecast with statsmodels or scikit-learn, draw the chart with matplotlib or seaborn, and handle the café clocks with pytz and python-dateutil. The list is worth checking during design, because the container has no internet access and no other packages can be installed at runtime.